To get a request covered by Enterprise Frontier Safeguards (EFS, beta), direct it to a workspace where EFS is on. Turning on the feature affects a specific workspace, and the Default Workspace can't use it. On Claude Models on Google Cloud (Anthropic managed), the value to use is the new workspace's ID. It is needed both for the setup test requests and afterward, for all real traffic that should fall under EFS.